**Two routes that use existing records: logs and run counts**

Logs are the measurement route for Claude API latency changes that act on the shape of traffic, that is, on the pattern in which requests arrive rather than on the content of one request. A count on recorded runs is the route for a limit. The two are distinct: traffic-shape changes go to the logs, limits go to the count. Neither replaces the project's quality eval, which any change must pass before it is called a win.